**Q: Our registered agent sends a compliance spreadsheet. I believe the entity-compliance skill can read that directly, so I don't need to type each filing in?**

Correct. The entity-compliance skill of the corporate-legal plugin (anthropics/claude-for-legal) has an upload mode for this:

```
/corporate-legal:entity-compliance --update --from-report
```

You upload a compliance report from CT Corp, National Registered Agents or a similar service, as PDF, CSV or Excel. The skill has Claude read it and extract four kinds of information for each entity: the filing type and due date, the last filed date if the report includes one, the good standing status and the date it was confirmed, and any flags or warnings from the agent. Claude then updates the matching entities in the compliance tracker.